The status code of a failed Workload Identity Federation exchange tells you where to look next. With a 400, read the response message: it states the problem, and the Claude Console's authentication history will have nothing, because Anthropic rejected the request before confirming the rule's organization. With a 401, the submitted JWT was denied and the body explains nothing further. `POST /v1/oauth/token` returns these as `invalid_request_error` and `authentication_error` respectively, in the Claude API's standard error shape.